**Changing a Claude project's visibility after creation**

*Oops. I made my Claude project visible to the entire organization and meant to keep it to a few people. Do I have to delete it and rebuild from scratch?*

There's no need to rebuild. On Claude Team and Enterprise plans, you can change the visibility of a project you created at any time, in either direction. Open the project and click "Share" to the right of its name. Under General access, click "Everyone at [your organization]" and pick "Only people invited" to make it private. To go from private to public, click "Only people invited" in the same place and pick "Everyone at [your organization]"; that option assumes public projects are enabled for your organization.